**Eight consecutive prompt box fills**

Eight is the highest number of times in a row that mods should fill the prompt box in Claude Code. A mod author whose code fills the box repeatedly should keep consecutive fills to that count or fewer. The error tied to this limit includes the text `dispatches in a row for fills by <mods>`, and it lists the mods that need changing. Edit each listed mod until its run of fills stays within eight.